# Choosing an enum schema for an MCP elicitation field

An elicitation field in the Model Context Protocol (MCP) offers the user a fixed list of values. SEP-1330 (created 2025-08-11, Final, kept as a historical record while the current specification is authoritative) gives four non-legacy shapes. Two questions decide among them: can the user pick more than one value, and are the raw values fit for display?

**One pick, readable values.** Use a string with `enum`. The proposal left this form unchanged.

```json
{"type": "string", "title": "Color Selection", "description": "Choose your favorite color", "enum": ["Red", "Green", "Blue"], "default": "Green"}
```

**One pick, values that need labels.** Replace `enum` with `oneOf`, where every entry holds the value in `const` and the display name in `title`. This is the standards-compliant alternative to the legacy `enumNames` property, and its `default` is the `const` value.

```json
{"type": "string", "oneOf": [{"const": "#FF0000", "title": "Red"}, {"const": "#00FF00", "title": "Green"}, {"const": "#0000FF", "title": "Blue"}], "default": "#00FF00"}
```

**Several picks, readable values.** Switch `type` to `"array"`, move the list into `items`, and give `default` as an array.

```json
{"type": "array", "title": "Color Selection", "minItems": 1, "maxItems": 3, "items": {"type": "string", "enum": ["Red", "Green", "Blue"]}, "default": ["Green"]}
```

**Several picks, values that need labels.** Put the `const`/`title` objects inside `items`. The proposal's JSON example does so with `anyOf`, although its TypeScript type `TitledMultiSelectEnumSchema` names `oneOf` at that position.

```json
{"type": "array", "minItems": 1, "maxItems": 3, "items": {"anyOf": [{"const": "#FF0000", "title": "Red"}, {"const": "#00FF00", "title": "Green"}, {"const": "#0000FF", "title": "Blue"}]}, "default": ["Green"]}
```

In the interface, the gap between single and multiple selection amounts to radio buttons versus checkboxes.